`create_payment_link` is the Airwallex call that the invoice-chase skill in Anthropic's Small Business plugin uses when the owner asks for a pay link on a ledger-only invoice. It is given these fields:

```
title, amount, currency, reference, metadata
```

Both `reference` and `metadata` are set to the ledger invoice number, and `shopper_email` is left out. The link is created inside the batch approval, the owner's sign-off on a batch of reminders, and never on its own.